Yuki's integration tests take a long time, so she keeps a spare terminal window open just to run them and flips back to it now and then. She would rather start the command from where she manages her Claude sessions and look in when it suits her.

Claude Code 2.1.154, released May 28, 2026, added this to `claude agents`, the agents view. Typing `! <command>` there ran a shell command as a background session, which the user could attach to and detach from:

```
! npm test
```

The same ability was available from the command line as `claude --bg --exec '<command>'`:

```bash
claude --bg --exec 'npm test'
```

With either form, Yuki could attach to watch the test run, detach to get on with other work, and close the spare window.